**Choosing how an MCP implementation handles credentials**

The transport decides which auth approach Model Context Protocol (MCP) 2026-07-28 recommends. Over STDIO, credentials come from the environment, and applying the protocol's HTTP auth specification there is a SHOULD NOT. A client and server are also permitted, at the MAY level, to agree on a custom strategy for authentication and authorization. For an implementation running on an HTTP-based transport, the specification it SHOULD conform to is MCP's Authorization framework.